Human competencies for using AI respond to something in the machine, and four properties of AI account for what that something is. Claude Academy therefore treats the two as sides of a single system. The human side is the 4D Framework with its 4D competencies, and the machine side is the Capabilities and Limitations framework taught in the AI Capabilities and Limitations course.